**Why does my multiagent session take minutes to report idle when a subagent made its custom tool call right at the start?**

Session status in Claude Managed Agents (beta) aggregates all of the session's threads, one per working agent. The session turns `idle` only when no thread is `running`, so one busy agent holds back `session.status_idle` even though another subagent is already waiting on you. That event can arrive long after the call was made.

You don't have to wait for it. The subagent's call is cross-posted to the primary thread, the session-level stream, as an `agent.custom_tool_use` event, and you can act on each call's outcome as soon as that event arrives. Tool output goes back in a `user.custom_tool_result` event with the `custom_tool_use_id`.